A junior engineer at a logistics firm has been writing start and stop timestamps to a file around every Claude call, then matching lines by hand to work out which steps belonged to one customer request.

OpenTelemetry tracing of Claude requests gives that bookkeeping a standard structure built from two ideas. A span is one timed step. It has a name, a kind, a status and key-value attributes. A trace is the tree of spans that share a trace ID, so steps belonging together are grouped by that ID and nested under each other.

The Claude SDK emits a span for each request it sends, and the Claude API (on the Claude API only) emits spans for the work inside the request. Both halves were in beta as of October 13, 2026, so span names and attributes can change between versions.